Keiko, an office manager at a small publishing house, needs to order a second monitor for an editor through IT. She isn't sure what the company offers or what the item is called, and she wants to look it up and request it from her Claude conversation.

The Freshservice plugin for Claude provides service catalog tools, where the service catalog is the set of items that can be requested. Its Claude marketplace listing names five. `fetchServiceCatalogCategories` covers the categories, `fetchServiceCatalogItems` and `fetchServiceCatalogItem` cover the items, and `fetchServiceCatalogItemSearch` covers searching for one. The fifth, `placeRequestServiceCatalogItem`, is the tool for placing a request for a catalog item. Keiko's task lines up with the search tool for finding the monitor and with `placeRequestServiceCatalogItem` for asking for it.